A help-desk technician has two tickets from colleagues setting up Claude Code. One quotes `The browser can't return the sign-in to Claude Code automatically`, and the other quotes `Couldn't start the local listener that receives the browser sign-in`. She has been treating them as unrelated faults.

Both have the same cause. When someone signs in through the browser with `/login`, `claude auth login`, or `claude setup-token`, Claude Code opens a port on `127.0.0.1`, and the browser returns the sign-in result to that port. Either message means Claude Code couldn't open it.

The outcomes differ, so she can sort tickets by wording. With the first notice, sign-in continues without the port, using a URL and a pasted code. With the second message, the sign-in stopped and the same command has to be run again.